**Why repository deny rules don't restrict a shell scan**

A deny rule in a repository's `.claude/` settings won't limit a vulnerability scan started from the shell, and the repository's hooks aren't loaded for it. Server-managed settings from your organization are also out of effect while that scan is inside the Linux sandbox. Without the sandbox, selected with `--no-sandbox`, it operates in Claude Code's auto mode and has your user's access. All of this describes the Claude Security plugin's `claude-security` command.